**One bad entry, and the rest of the rules**

Tomasz manages workstations for a game studio. Reviewing last week's rollout, he notices that one entry in the company's Claude Code policy file is invalid. He worries that the mistake wiped out everything else in the file, including the plugins he required on every machine.

The outcome depends on whether the file parses. `managed-settings.json` is the file-based way to deliver managed settings, the policy that controls which plugins Claude Code installs and allows. When that file is valid JSON and contains a single invalid entry, the rest of its policy stays in effect. Tomasz's other keys still apply while he corrects the faulty entry.

Invalid JSON is the harsher case. Claude Code then refuses to start and prints an error naming the file, so a file that failed to parse would have stopped the studio's developers at launch.